**Q: A colleague told me `onAppSignalPanelUpdated` is an optional callback on Zoom's meeting event interface and that I can leave it out of my Windows build. True?**

Not when `WIN32` is defined. The Windows build-errors guide in the Zoom plugin for Claude lists this `IMeetingServiceEvent` method, for SDK v6.7.2.26830, as required under that condition. Its example listener wraps the override in a preprocessor check:

```cpp
// Required when WIN32 is defined
#if defined(WIN32)
void onAppSignalPanelUpdated(IMeetingAppSignalHandler* pHandler) override;
#endif
```

Leaving it out is one of the cases that the guide shows under error C2259, "cannot instantiate abstract class". The accompanying message says that pure virtual function `IMeetingServiceEvent::onAppSignalPanelUpdated` has no overrider.